**I always submit a job and then subscribe to its output. Same habit for Claude Managed Agents?**

Flip it around. With Claude Managed Agents (beta), you subscribe first and submit second. A stream carries only events emitted after it opens, so sending first creates a race condition in which the agent's earliest events can be emitted before you are listening. In Python, put the send call inside the stream's `with` block:

```python
with client.beta.sessions.events.stream(session.id) as stream:
    client.beta.sessions.events.send(
        session.id,
        events=[
            {
                "type": "user.message",
                "content": [{"type": "text", "text": "List the open TODO comments"}],
            },
        ],
    )
    for event in stream:
        print(event.type)
```

By the time the `user.message` goes out, the stream is already open to receive whatever the session emits in response.